Failed turns after a gateway answered 401 or 404 could come from a change to Auto mode in Claude Desktop v6.28899.2, released on 2026-11-19 for third-party (3P) deployments. On Gateway connections, Auto mode's requests started including details of the session, among them Git state, a user name, folder paths and rules, and a refusal with either status ended the turn in failure. Until Claude Code drops the built-in check, a value of `false` in `inferenceGatewayAutoModeServerChecks` prevented this.